**The "Prompt evaluation" module**

"Prompt evaluation" is the second module in "Building with the Claude API," a course on Claude Academy. After an introductory lesson that shares the module's name, it presents A typical eval workflow, Generating test datasets, Running the eval, Model based grading, and Code based grading. "Eval" is short for evaluation. The module finishes with a quiz on prompt evaluation.